Kwame plans to skip separate storage entirely: every file that Claude exchanges with his note-taking connector will pass through his MCP server. As a fallback, he considers pointing Claude at a test machine's IP address. He assumes nobody has to sign off on either.

With file transfers for Claude connectors, an experimental feature, Anthropic must approve the hosts that store a connector's files. A connector needs at least one approved host even if every file goes through its MCP server, so Kwame still has to request approval, and should do so before building.

Besides approved hosts, Claude can get files from the MCP server's own host and send files to it with `include` credentials. Claude refuses a URL on any other host, on an IP address, or on another company's storage or CDN host that all its customers share. That rules out his fallback.